**Review Questions for a Zoom Meeting SDK Integration on Electron**

A reviewer can check an Electron integration against the Authentication Pattern example from the Zoom plugin, a partner-built Claude plugin in Anthropic's `knowledge-work-plugins` GitHub repository. Each question below pairs with what that pattern expects.

**Which component creates the token?** The pattern splits the work in two. Generating the Meeting SDK JWT, the signed JSON Web Token used for SDK authentication, is the backend's job. The Electron app's job is to use that token to authenticate with the SDK.

**What does the Electron bundle contain?** Look for the SDK secret and for any logic that signs the JWT. Neither may be persisted in the bundle, and finding either one means the integration breaks a stated guardrail. The token is generated on the backend.

**In what order does the app act?** The expected sequence begins with SDK initialization. Next, the SDK JWT goes to the auth module. The app then waits until the auth callback reports success, and joining or starting the meeting is the last of the four steps. An app that attempts to join a meeting right after sending the JWT, without waiting for the callback, departs from this sequence.

**What happens when the auth callback reports an error?** The guardrail reads "Fail fast on auth callback errors and show actionable logs." A reviewer checks both halves: that the app fails promptly on such an error, and that the logs it shows are ones a person can act on.